An operations engineer at an event-ticketing company wants to try the company's own encryption key on the production Claude Platform workspace for a week, then detach it if the team changes its mind. A cleanup job in their cloud account also deletes keys that look unused.

Both habits clash with how customer-managed encryption keys (CMEK) work. Attaching a key to a workspace can't be undone, so the week-long trial has no rollback. And if the key is deleted, Anthropic can't recover the data it protects.

The irreversible step is the Admin API's attach call, which in the Python SDK is `client.organization.workspaces.update("<workspace-id>", external_key_id="ekey_<id>")`. Before running it, the engineer should confirm that the workspace and the external key ID are the intended ones, and exclude the key from the cleanup job.